# Briefing: RBAC Roles and RBAC Groups in the Claude API

**Subject.** The Claude API's beta organization endpoints expose two RBAC resources. An RBAC Role grants permissions in the organization, and an RBAC Group collects Users in the Claude Enterprise tenant.

**Inspecting roles.** Three `GET` calls describe roles:

- `GET /v1/organizations/rbac_roles` lists the RBAC Roles in the organization.
- `GET /v1/organizations/rbac_roles/{rbac_role_id}` retrieves one role by its ID.
- `GET /v1/organizations/rbac_roles/{rbac_role_id}/permissions` lists the permissions that the role grants.

A reviewer who wants to know what a particular role allows can list the roles and then request the permissions of the one in question.

**Editing groups.** A group's name and its membership can both be changed through the API:

- `POST /v1/organizations/rbac_groups/{rbac_group_id}` is the Update RBAC Group call, and it updates the group's name.
- `POST /v1/organizations/rbac_groups/{rbac_group_id}/members` adds a User to the group, while `GET` on the same path shows the current members.
- `DELETE /v1/organizations/rbac_groups/{rbac_group_id}/members/{user_id}` takes a User out of the group.

**Restriction to plan around.** Some groups are provisioned by an identity provider and carry the source type `"scim"`. The API cannot modify such a group, so the rename call does not work on it. Its membership cannot be modified through the API either, which rules out both adding and removing Users.